An organization with both macOS and Windows devices can give Claude Desktop on 3P a separate Windows location for the script that prints its Claude Platform on AWS key. Paths for this method are absolute. The script's path goes in **Helper script**, which the method needs, and the Windows one goes in **Helper script (Windows)**, which is optional. In a configuration, those two fields correspond to `inferenceCredentialHelper` and `inferenceCredentialHelperWindows`.